Builders, developers and founders in Europe had two days with the teams that build Claude when Anthropic took its Code w/ Claude event to London. The program mixed three formats: keynotes, breakout sessions and workshops. Anthropic's write-up, dated May 26, 2026, said the gathering had taken place that week and called it Code w/ Claude London 2026.